"Test command" is step four of the workflow that the command-development skill, in Anthropic's plugin-dev toolkit, gives for Claude Code slash commands. It has four parts. The author invokes the command with `/command-name`, verifies that arguments work, checks bash execution (shell commands whose output is embedded in the prompt), and tests file references (the `@` syntax that includes a file's contents).